Alex Devkar, SVP of Engineering and Analytics at the online car retailer Carvana, commented on the practice of scheduling Claude Tag, a Slack-based AI agent, to check pipelines and feature flags hourly. In Anthropic's Carvana case study he named two benefits of the approach: it costs less than continuous monitoring, and it helps engineers stay focused on higher-priority work.